# Worked example: who asked the Office agent to change the workbook?

A finance team notices unfamiliar edits in a shared Excel workbook and asks its administrator, Priya, which colleague requested them. The company runs Office agents, Claude's add-in for Excel, Word, PowerPoint and Outlook, as a direct provider deployment on Amazon Bedrock. Its spans (timestamped trace records) go to a custom OpenTelemetry collector. The same reasoning holds for Google Vertex AI or a gateway.

Priya cannot search the traces for a name, because spans in this mode contain no user identity. She combines three pieces of evidence: a session, a file and an identity log.

**The file.** The `document.url` attribute identifies the file being worked on, so she looks for spans where it points to the workbook.

**The session.** She notes the `session.id` on those spans and filters on it to set that session apart from all others.

**The person.** Her company stood up a bootstrap endpoint when deploying the add-in. That endpoint receives the user's Entra ID token as a Bearer header, so its request log can tie a session to a user. Priya correlates the session with the log and attributes it to an analyst.

She then sorts the session's `agent.query` spans, one per user turn, and reads the prompts and tool calls in sequence. Since the file is a spreadsheet, the `agent.tool_execution` spans also show `sheet.cells_written`.

The outcome is a complete, ordered transcript of the interaction, which a Claude.ai deployment would yield as well. It shows the analyst's prompts and the agent's actions but not the assistant's response text, which is not included in span data.